# Who decides what when scripts run

Control in a Claude Managed Agents session with async tools (beta, header `managed-agents-2026-04-01`) is divided among a few parties. The agent starts scripts, and each script makes tool calls.

**The script** chooses which calls to make, and calls are its sole access to files, the network and credentials. It can't use a tool that the session doesn't have, for example one that you removed: that call doesn't run, leaves no event, and gives the agent an error. A call to a tool of an MCP server that the API couldn't use fails as well, but it can have events.

**The agent** starts scripts and can end them. Calling one of its tools directly, outside a script, gets it an error, with no run and no event.

**The server** decides timing. It may let calls run simultaneously, even calls that modify the same files, yet the API promises no overlap for any pair. It can delay a call while others run or wait on your answer, or while the agent is responding, listing the thread's scripts or ending one. A large amount of unread output can lead it to pause scripts.

The server also chooses which scripts end when a thread's open scripts exceed their shared memory limit. One or more are ended, not necessarily the one that crossed the limit. Their open calls are closed, and the agent gets an error. In a cloud environment, the script's running command and the background processes it started are ended too, just as when the agent ends a script. The command gets no chance to clean up, so locks or partly written files can remain.

**The worker**, in a self-hosted sandbox, determines which shell runs each `bash` call. Several of those calls can be open at the same time.